"Introduction to evals" is a course on Claude Academy, found at academy.claude.com. Its content is divided into three parts. "Before launch" comes first, "After launch" comes second, and "Quiz and next steps" closes the course. The first two parts hold the lessons and are named for their timing relative to a launch, while the third contains the course quiz and the completion badge.